**Q: How does Claude Agent reach the IDE's features in JetBrains?**

It goes through the JetBrains MCP server, which gives the agent access to IDE functionality. Claude Agent, the coding agent that JetBrains built on Anthropic's Claude Agent SDK, operates directly within JetBrains' AI Chat interface. Anthropic's case study on JetBrains calls this "native IDE access" and lists it among the key advantages of the integration. With it, developers can navigate codebases, execute searches and apply refactorings without switching contexts. The work stays inside the IDE, and there is no standalone tool to manage.